A platform engineer at a media company is about to let a batch script run over the weekend. His worry is simple: if the script loops forever, or if one of the team's credentials has leaked, nothing would stop the usage until Monday. His organization uses the Claude API with custom rate limits.

For organizations with custom rate limits, the Claude Console offers two safeguards. Spend limits are set on the Spend limits page at platform.claude.com/spending/spend-limits, and workspace rate limits are set on the Rate limits page at platform.claude.com/spending/rate-limits. These limits protect against unexpected usage caused by leaked API keys or errant scripts, which are the two cases he fears. He should configure both before launching the job. Organizations with standard rate limits are pointed to a different control, auto-reload on the Console's Billing page.